**Q: I write long structured docs and live on heading shortcuts. What does Claude Docs use for heading levels, and can I fold a section away?**

Hold Cmd+Option on a Mac, or Ctrl+Alt on Windows, and press a digit. The numbers 1 through 6 set heading 1 through heading 6, so Cmd+Option+2 (Ctrl+Alt+2) gives you heading 2. Zero sets normal text: Cmd+Option+0 or Ctrl+Alt+0.

Folding is supported as well. Cmd+Option+Return (Ctrl+Alt+Enter on Windows) collapses a heading's section, and the same keys expand it again. Two conditions apply: the cursor must be in the heading, and that heading must have something under it.